**`apiKeySource: "none"` (TypeScript Agent SDK)**

`none` is one of the four values Claude Code reports in `apiKeySource`, the field on the TypeScript Agent SDK's `SDKSystemMessage` init message that tells where the session's API key came from. It means that no API key is in use. It does not mean the session is unauthenticated: the session authenticates by some other route, for example a claude.ai login, a bearer token, or a cloud provider.